**Quick rule of thumb for which blocks in a Claude API response I have to answer?**

Go by the block type.

- `tool_use` comes from a client tool. Your code runs it and replies with a `tool_result`. The category includes tools you define and Anthropic-schema client tools such as the Bash tool.
- `server_tool_use` comes from a tool that Anthropic runs, such as web search. Its `id` has the `srvtoolu_` prefix, and it never needs a `tool_result` from you.

This block requires no reply:

```json
{
  "type": "server_tool_use",
  "id": "srvtoolu_01A2B3C4D5E6F7G8H9",
  "name": "web_search",
  "input": { "query": "latest quantum computing breakthroughs" }
}
```

The deciding question is who executes the tool, so a schema written by Anthropic doesn't make something a server tool.